**Before I let the Claude Code CLI drive my Mac, what safety settings do I have to configure?**

None of the built-in guardrails for computer use need configuration. There are five:

* **Per-app approval**: Claude controls only apps you approved in the current session.
* **Sentinel warnings**: apps that grant shell, filesystem, or system settings access are flagged before you approve them.
* **Terminal excluded from screenshots**: Claude never sees your terminal window.
* **Escape**: pressing `Esc` in the terminal stops Claude.
* **Lock file**: a single session controls the machine at a time.

These measures reduce risk, but computer use still runs on your actual desktop with access to approved apps, unlike the sandboxed Bash tool.